**From installing a package to running the tests**

Picture an assistant built on the Claude API that must install a project's packages, configure its environment, kick off the build and then run the test suite. Another might tidy a folder of files, execute an analysis script over a dataset, or automate a recurring task with a script. These jobs cover environment setup, development workflows, data processing and system automation, and all of them come down to shell commands. The tool meant for them is the bash tool (`bash_20250124`), a client tool whose commands run in the application's own bash session.